Arrival of the buffered `agent.message` ends a preview in Claude Managed Agents event deltas (beta). Match it to the preview by `id`, throw away the accumulated text, and render the message's content in its place. This is safe because the buffered event is the last thing the connection delivers for that `id`. A related guarantee covers the beginning: one connection emits at most one `event_start` for any `event_id`.